**Questions and answers: making changes with the Jobber plugin for Claude**

*What is the Jobber plugin?*
It is a plugin in the Claude marketplace, found at claude.com/marketplace/plugins/jobber, that brings a user's Jobber business context into Claude. It is presented under the line "Get answers and take action with context from your Jobber account."

*Which parts of a Jobber account does it cover?*
The marketplace listing says users can get answers and take action across their clients, quotes, jobs, invoices, payments, and schedule.

*Which listed tools have create in their names?*
There are three: create_client, create_property, and create_request.

*Which have update in their names?*
There are also three, and they cover the same record types: update_client, update_property, and update_request.

*Which record types have both a create tool and an update tool?*
Clients, properties, and requests do. Each has one create tool and one update tool, giving six tools across the three types. No create or update tool is listed for any other record type.

*Do changes go through without the user seeing them?*
According to the listing, they do not. Its wording on this point is "Review and approve changes before they’re made," which places the user's review and approval ahead of the change.